**Feature specification: two-pane tutor view streamed from Claude Opus 5.6 (Python SDK)**

*User story.* A student using our maths tutor sees Claude's reasoning summary in the left pane and the answer in the right pane.

*Approach.* A stream opened with `client.messages.stream()` in the Anthropic Python SDK can be read through `stream.text_stream` or through `for event in stream:`. The first yields response text and suits a single-pane view. This feature has to separate kinds of content, and Claude may return text, thinking blocks or tool use, so it iterates over typed events.

*Requirements.*

1. The request includes `thinking={"type": "adaptive", "display": "summarized"}`. Without the `display` opt-in the left pane stays blank, because thinking text is empty by default on Opus 4.7+, Sonnet 5+, Fable 5/5.1/5.2 and Mythos 5/5.1/5.2.
2. Routing uses `event.delta.type` on `content_block_delta` events, which carry increments of content. A `thinking_delta` sends `event.delta.thinking` left, and a `text_delta` sends `event.delta.text` right.
3. The kind of a newly opened block is read from `event.content_block.type`, on `content_block_start` events.
4. The left pane shows a placeholder once a thinking block starts. Claude Opus 5.6 sends a summary only after its thinking block has finished, and Claude Sonnet 5.6 does the same.

*Sketch.* Here `left` and `right` are our own lists backing the panes.

```python
left, right = [], []
with client.messages.stream(
    model="claude-opus-5-6",
    max_tokens=64000,
    thinking={"type": "adaptive", "display": "summarized"},
    messages=[{"role": "user", "content": "Why is 91 not prime?"}]
) as stream:
    for event in stream:
        if event.type == "content_block_start":
            if event.content_block.type == "thinking":
                left.append("[Thinking...]\n")
        elif event.type == "content_block_delta":
            if event.delta.type == "thinking_delta":
                left.append(event.delta.thinking)
            elif event.delta.type == "text_delta":
                right.append(event.delta.text)
```